A supply manager runs weekly calls with partners in three countries, and misunderstandings across languages and customs cost him time. He wonders whether his meeting software's maker had plans to help.

At the time of Anthropic's case study, Zoom planned to expand AI Companion, its AI assistant, with a focus on cross-cultural communication. Chief Technology Officer Xuedong Huang said: "We're exploring ways to use Claude to break down language barriers in global meetings and automatically generate culturally nuanced communications. Our goal is to make Zoom an AI-first productivity hub that adapts to each user's unique needs." Huang described this as exploration and a goal, so the manager should treat it as Zoom's stated direction and not as a feature the case study reported as available.